Some products let each customer create OAuth clients of their own. A Claude connector for such a product can ask the customer to provide the client when connecting, in place of a client that Claude registers or that Anthropic holds. In practice an administrator usually does this setup for the whole organization. The approach doesn't suit customers who can't create OAuth clients, and for them the connector should rely on CIMD (Client ID Metadata Document) or DCR (Dynamic Client Registration). The authentication type that collects the client from the customer is `custom_connection`.